**Can the answering model change in the middle of a stream?**

*My understanding was that once Claude starts streaming, that model finishes the reply. Still true with `fallbacks` set?*

No. With server-side fallback, a beta (`server-side-fallback-2026-07-01`) on the Claude API and Claude Models on Google Cloud (Anthropic managed), a safety classifier can refuse partway through a stream, and another model can then take over. Your application can keep rendering text as it arrives and mark where the handover happened.

Plan for three side effects. Each attempt's `max_tokens` limits only that attempt's output, so the stream's total can run higher. With structured outputs, unfinished JSON can precede the `fallback` block, so read the last `text` block. The tool runner works without streaming, but its stream can fail after a fallback.